When Claude reads cells in an open workbook, text in a document or presentation, an email, or calendar content, that material goes to Anthropic as part of the conversation. Files that the user attaches are transmitted as well. Local storage of chat history in the browser does not mean the data stays only on the device when using the Claude for Microsoft 365 add-ins for Excel, PowerPoint, Word, and Outlook.